There are two ways to change an agent after a risk detection finding in Claude Managed Agents: by hand or through Claude Code. The manual route begins with **Open agent**. The other route uses a prompt that can be read in full through **Show full prompt** and then passed along with **Open in**; both of those controls are located under **Fix with Claude Code**.